**Why a Managed Agents tool call is asking for approval**

When a tool-use event in a Claude Managed Agents session (beta `managed-agents-2026-04-01`) shows `"evaluated_permission": "ask"`, the call is paused until the client responds, and the explanation lies in the tool's permission policy. There are two possibilities. Either the policy is `always_ask`, or the policy is `auto` and it ended with no determination for that call. An application whose tools use `auto` therefore still needs code that handles paused calls.